Someone building a progress screen for Claude Managed Agents (beta) might plan to show the workflow that the agent wrote, or the moment the agent called to start a run. Neither item is visible to the client. With dynamic workflows, where the agent writes a workflow and decides whether to run it, the screen has to be built from the run's events. Those are the `workflow_run.*` events, such as `workflow_run.phase_started`, `workflow_run.phase_ended` and `workflow_run.status_ended`, which show up on the primary thread's stream.